**The field is named `slack_channel_id`, so I copied the channel ID out of Slack for my Claude Tag Bundle attachment. That's the right value, isn't it?**

It isn't. The Claude Tag API (beta, Claude Enterprise organizations only) expects the channel's `slch_` ID, which differs from Slack's own ID. Find that ID first, then pass the target after the Bundle's ID in Python:

```python
client = anthropic.Anthropic()

target = client.beta.organization.claude_tag.bundles.targets.create(
    "capp_011CZkZjLP1cWxj5EtMmdgbq",
    target={
        "type": "slack_channel",
        "slack_channel_id": "slch_011CZkZmRt4vNq8sHbYw2KdX",
    },
)
```

Only channels that are set up have an ID in the API. Once the Bundle, a named set of access, is attached, the channel's members can use it through Claude. Keep sensitive Bundles on private channels only.